**`/memories`: where recall across conversations lives**

`/memories` is the directory used by the Claude API memory tool. Claude stores information there as files and retrieves it later, and the files persist between sessions, so something noted in one conversation is available in another. A tutoring assistant, for example, could keep a file on which chapters a course has covered. The tool is client-side, meaning the developer's implementation controls storage. Secrets are off limits: API keys, passwords, tokens and similar values must never be stored in memory files.